From 99 hours to 11: that is the reported fall in biweekly driver and warehouse associate overtime at a Texas nonprofit once it began staggering start times. Before the change, the extra hours kept landing on the same few drivers. The staggered schedule grew out of an analysis of routes, shifts and delivery requirements that Claude helped carry out. The figures are Montgomery County Food Bank's own, published in its Claude customer case study.